Sellers on a vintage clothing marketplace upload garment photos, and some attach a voice memo or a sizing sheet as a document. The listing helper bundles all of this into one `user` message with the OpenAI SDK. On a trial run against Claude, photo-only listings succeed and the others return a 400 error.

The pattern matches what Anthropic's OpenAI SDK compatibility layer supports for `user` content on the Claude API. Images work as content parts of type `image_url`. Their `url` sub-field is fully supported, while `detail` is ignored, so setting it has no effect. Audio and file inputs are not supported: a request that includes an `input_audio` part or a `file` part returns a 400 error. For the trial, the developer should strip those two part types and send only text and `image_url` parts. If the sizing sheets are PDFs, PDF processing is available in the native Claude API.